# `block-rm.sh`

`.claude/hooks/block-rm.sh` is an example Bash script for a Claude Code `PreToolUse` hook on macOS or Linux. It pulls the command out of the JSON input with `jq -er`, searches it with `grep -q 'rm -rf'`, and on a match builds a deny decision with `jq -n`. Any other command, such as `rm file.txt`, reaches `exit 0` and receives no decision.

```bash
#!/bin/bash
COMMAND=$(jq -er '.tool_input.command // ""') || {
  echo '{"hookSpecificOutput": {"hookEventName": "PreToolUse", "permissionDecision": "deny", "permissionDecisionReason": "Hook could not read its input"}}'
  exit 0
}

if echo "$COMMAND" | grep -q 'rm -rf'; then
  jq -n '{
    hookSpecificOutput: {
      hookEventName: "PreToolUse",
      permissionDecision: "deny",
      permissionDecisionReason: "Destructive command blocked by hook"
    }
  }'
else
  exit 0
fi
```